**Result shape for `new_tab`, `switch_tab`, `close_tab`, and `list_tabs`**

These four tab-management members of the Claude API's browser use tool (`browser_toolset_20260801`) have a fixed success format: `content` is exactly one `browser_state` block, from which the API renders the result. A `new_tab` result also needs exactly one `tab_opened` matching the active tab. Other shapes cause an `invalid_request_error`. Valid `content` for `new_tab`:

```json
[
  {
    "type": "browser_state",
    "tabs": [
      { "tab_id": "tab-1", "title": "Documentation", "url": "https://example.com/docs" },
      { "tab_id": "tab-2", "title": "Pricing", "url": "https://example.com/pricing", "active": true }
    ],
    "state_changes": [{ "type": "tab_opened", "tab_id": "tab-2" }]
  }
]
```